A background Bash command or background subagent may still be working at the moment you decide to try another approach in a copy of your Claude Code conversation. The work continues, and the place to look for its results is the copy you moved into, because the original session will not show them. This is how in-flight background tasks are handled by `/branch`, which switches the running Claude Code process over to the new transcript.